Subscription identity in webhook mode of SEP-3415, the Model Context Protocol (MCP) Events extension created 2026-10-05, is the tuple `(principal, delivery.url, name, arguments)`, where `principal` is the authenticated caller. Webhook mode requires an authenticated principal, and including it in the identity blocks cross-tenant tampering, such as guessing the tuple to unsubscribe another tenant or rotate its secret. The `id` that the server derives is a routing handle only and is not a capability.